**How should the `messages` list be ordered when I return a tool result and want Claude to think about it?**

Use three entries: the user's question, Claude's first response as an assistant message, then a user message carrying the result. The result's `tool_use_id` must equal the `id` of the `tool_use` block. In Python:

```python
tool_use_id = "toolu_01D7FLrfh4GYq7yT1ULFeyMV"

messages = [
    {"role": "user", "content": "Will product MUG-7 sell out before a reorder lands?"},
    {"role": "assistant", "content": [
        {"type": "tool_use", "id": tool_use_id, "name": "get_record", "input": {"id": "MUG-7"}}
    ]},
    {"role": "user", "content": [
        {"type": "tool_result", "tool_use_id": tool_use_id,
         "content": "stock: 140, sales by week: 20, 35, 61, suppliers: SUP-2, SUP-5"}
    ]},
]
```

Pass that list to `client.messages.create` with `model="claude-opus-5-6"`, `max_tokens=16000`, your `get_record` tool definition and `thinking={"type": "adaptive", "display": "summarized"}`. Claude Opus 5.6 can then open its reply with interleaved thinking, meaning reasoning between tool calls. The assistant message should be Claude's response sent back whole, including any thinking blocks.